Two small jobs land on the desk of a developer at a shipping line whose staff use Claude through claude.ai: a script that invites new hires, and another that copies activity records into an operations report. He assumes that each job needs its own type of credential.

In a Claude Enterprise organization, one type covers both. The Admin API, which manages members and invites, takes an Enterprise Admin API key. The Compliance API, which reads activity records, takes the same kind of key, and so does every other API that has Enterprise Admin API key scopes. What a particular key reaches depends on the scopes it holds, so he picks scopes to match each script.

The key manages and reports on the organization; it can't call Claude. Sending messages takes a Developer API key, which works with APIs such as Messages and Files.